**`"result": "allow"` and who runs the tool**

`"result": "allow"` in a `user.tool_confirmation` event releases a waiting call in Claude Managed Agents (beta), and the tool then runs. Custom tools involve more work on your side: your application runs the allowed tool and sends its result. The session continues once all blocking calls have been resolved. When more than one call is waiting, a single `events` request can hold several confirmations.